Priya manages reporting for a regional furniture retailer. Her company keeps its analytical data in a Google Cloud product, and a colleague asks her whether there is a ready-made way to bring that data into their work with Claude. She wants to know where to look and what the thing is called.

The Claude marketplace on claude.com has a listing named Google Cloud BigQuery, found at claude.com/marketplace/plugins/bigquery-connector. Its tagline reads "BigQuery: Advanced analytical insights for agents." The page carries an "Add to Claude" link, which opens in a new tab, and that link is how the integration is added to Claude. Priya can send her colleague the address and point him to that link. The listing also describes what the connector is for and names the tools it provides, so both of them can read it before adding anything.